**Q: My Zoom Video SDK app is in C#, so I figure .NET handles the memory side and I only need to catch exceptions around joining. Am I missing anything?**

You are missing several things, judged against the production checklist in the Zoom plugin's UI Integration Guide for the Zoom Video SDK on Windows. For memory, it says to track and clean up all native handlers. The guide's review found a `RemoteVideoHandler` memory leak in the C++/CLI Wrapper, the bridge that C# apps require. For disposal, the checklist says to implement `IDisposable` with a destructor/finalizer, a pattern the review found missing from `ZoomSDKInterop.cs` in both the WinForms and WPF samples. For error handling, it says to wrap all SDK calls in try/catch, not just the join.